`oauth_dcr` and `oauth_cimd` are both supported auth types in Claude's MCP client. The first uses Dynamic Client Registration (DCR), and the second uses a Client ID Metadata Document (CIMD). Anthropic's `build-mcp-server` skill recommends CIMD over DCR for directory entries. For high-volume directory entries it says to prefer CIMD or Anthropic-held credentials, and the reason it gives is that DCR registers a new client on every fresh connection.